Lucía sets up new laptops for a small design agency. To save time, she asked Claude Code to write a saved login into its own credentials file on the machine. Claude's write was refused, and when it turned to a shell command that touched the same file, she was asked for permission first.

Two protections from Claude Code 2.1.326 (November 16, 2026) explain this. Claude's file tools were changed to refuse writes to Claude Code's sign-in files, such as `.credentials.json`. Separately, the Bash permission check, which reviews shell commands before they run, was changed to ask before more commands reach those sign-in files.

The two behave differently: a file tool refuses the write outright, while Bash asks. Lucía should drop the file-editing shortcut and read any such Bash prompt before answering it.